# Settings reference: four Claude Code options introduced in March 2026

Each entry gives the setting's purpose, its audience and the release that introduced it.

## `worktree.sparsePaths`
Introduced in Claude Code 2.1.76 (March 14, 2026), this setting applies to sessions started with `claude --worktree`. It was designed for large monorepos and uses git sparse-checkout so that only the directories you need are checked out.

## `feedbackSurveyRate`
Version 2.1.76 also brought a session quality survey. Enterprise admins can configure its sample rate with `feedbackSurveyRate`.

## `allowRead`
This sandbox filesystem setting arrived in 2.1.77 (March 17, 2026). It works together with `denyRead`, which marks regions where reads are denied. `allowRead` restores read access inside those regions, which makes it possible to deny a broad area and open an exception within it.

## `source: 'settings'`
A plugin marketplace source tells Claude Code where plugin entries come from. Release 2.1.80 (March 19, 2026) added `source: 'settings'`, under which the entries are declared inline in settings.json.

## Quick lookup

| Need | Setting | Introduced in |
|---|---|---|
| Smaller worktree checkout in a monorepo | `worktree.sparsePaths` | 2.1.76 |
| Survey sample rate for an enterprise | `feedbackSurveyRate` | 2.1.76 |
| Read exception within a denied region | `allowRead` | 2.1.77 |
| Plugin entries written in settings.json | `source: 'settings'` | 2.1.80 |

The command `claude --version` reports the installed version for comparison with the last column.